Code formatting and notebook structure get checked on every commit to anthropics/claude-cookbooks without the contributor having to start the checks by hand. Ruff handles the formatting, and a further check validates the structure of notebooks. If either check fails, the remedy is to correct the problems and commit once more. This automatic step is provided by the repository's pre-commit hooks, which are enabled by running `uv run pre-commit install`, or simply `pre-commit install`.